"List team" is a Zoom Scheduler API endpoint that has no team-specific scope in the Zoom plugin's granular OAuth scopes reference. Its row carries exactly the same two scopes as the "Get schedules" endpoint, one without a suffix and one ending in `:admin`:

```
| [List team] | `scheduler:read:get_schedule`, `scheduler:read:get_schedule:admin` |
```